**Correcting a mistyped server address**

While wiring up a taproom assistant for a craft brewery, a developer saved the manager's token against a server address with a typo in it. He goes looking for a way to edit the address in place.

Claude Managed Agents (beta) doesn't allow that edit. Credentials live in a vault, the per-user collection referenced when a session is created, and each one is identified by a key fixed at creation. An MCP credential's key is `mcp_server_url`, and an environment variable credential's key is `secret_name`, the name of the variable.

The fix takes two steps: archive the credential with the wrong URL, then create a new credential with the right `mcp_server_url`. Renaming an environment variable follows the same route. He needs his own copy of the token for the new credential, because secret values are write-only and API responses never return them.